The `rbac_role_permission_removed` activity records that a permission was removed from an RBAC (role-based access control) custom role. The Claude Compliance API returns it from `GET /v1/compliance/activities` as an `RbacRolePermissionRemoved` object. Its fields include `role_id`, `resource_id`, `resource_type` and `action`, the action that was permitted on the resource. A request records one activity per permission it asks to remove, including any the role already lacked, so a retry still leaves a complete audit record.